Incident response, data analysis and customer onboarding flows are examples of complex operations whose exact steps cannot be settled ahead of time. The same holds for development workflows in which automated tests supply feedback loops that support iterative problem-solving. Scaling operations of this kind is where AI agents are especially valuable, says "Building Effective AI Agents," a guide by Anthropic.